An auto-repair script watches an orchard's harvest forecasting agent and applies whatever fix an error message proposes. One morning it drafts a change that opens up the network completely. The agent runs on Claude Managed Agents (beta), and code in its `limited` cloud sandbox had a Claude API call rejected with a message ending in a suggestion to use a sandbox with full or unrestricted network access.

The developer should reject the draft. Sandbox-restriction errors from the Claude API may end with that suggestion, but acting on it means switching to `unrestricted` networking, under which anything in the sandbox can leave it.

The correct fix keeps the sandbox `limited` and moves the rejected calls out of it. The repair script needs a rule that stops it from following that closing suggestion.